A consumer-electronics buying guide needs a rule for when to paste fresh product data into the prompt, and the developer finds two dates attached to Claude Opus 4.5: May 2025 and August 2025.

They measure different things. August 2025 is the training data cutoff. May 2025 is the reliable knowledge cutoff, defined as the date through which the model's knowledge is most extensive and reliable, and for Claude Opus 4.5 it falls three months earlier. The earlier date is the one to build the rule on: a gadget launched in July 2025 lies past the reliable cutoff, even though it precedes the training data cutoff.

Current models move that line forward. Claude Fable 5.2 and Claude Haiku 5.5 have a reliable knowledge cutoff of June 2026, while Claude Opus 5.6 and Claude Sonnet 5.6 reach October 2026.